The v1 change in the support-desk example run of Anthropic's GitHub repository anthropics/single-agent-loop-kit folded the returns subagent into the main agent. After this fold, the main agent loads a returns skill on demand and makes the returns tool calls itself. Three tools are involved: `get_order`, `check_return_eligibility` and `create_return`. A note of the change is kept in `examples/support-desk/example-run/results/v1/change.md`, part of a real run recorded on 2026-10-08.